`leaf_index` and `organization_id` are the two parameters accepted by `GET /v1/compliance/transparency_log/inclusion`, which serves inclusion proofs for the Access Transparency log (beta, Compliance API). The first is a required integer of zero or greater that states the event's position in the log. The second is an optional string. The endpoint answers `400` when `leaf_index` is absent or when its value is anything other than a non-negative integer.